### Where the first send belongs in a streaming client

Three actions begin a streamed turn with custom tools in Claude Managed Agents, and their order in Python is set: connect to the session's events, post the prompt, then iterate over what arrives. In code, the send call sits inside the `with` block, above the `for event in stream:` line. The connection comes from `client.beta.sessions.events.stream(session.id)`, and the prompt is a `user.message` event passed to `client.beta.sessions.events.send`. This stream-first pattern means that the client is already listening when the agent starts emitting events such as `agent.custom_tool_use`.